While reviewing a parser for a grocery delivery app's audit service, a developer notices that it rejects any input with more than three lines of text or with a signature it cannot place. Strictness seemed safe when it was written.

For checkpoints from the Access Transparency transparency log (beta, Claude Platform Compliance API), it is too strict. A checkpoint is a signed note whose body holds the origin, tree size and root hash, and it can carry additional lines after the root hash. A verifier ignores the lines it does not understand. The signature still covers them, so they stay in the bytes being verified.

Signature lines get similar treatment. A line is ignored when its name differs from the verifier's origin (`axt.anthropic.com/<organization UUID>`) or when its key hash matches no key the verifier holds. The developer changes both rejections into skips.